**What actually happens to a Claude Managed Agents agent when I update it? And can I edit one we archived last month?**

An update that changes the configuration produces a new version of the agent, so its `version` number goes up. If the update changes nothing, no version is created and you get the existing one back. Fields you leave out of the request keep their stored values, so sending only a new `system` prompt leaves `tools`, `skills`, and the rest untouched.

The archived agent is off limits, though: the API rejects updates to archived agents. Claude Managed Agents is in beta, and in the Python SDK updates go through `client.beta.agents.update`.